**Q: A coworker says I should try "Cowork" in Claude. How is that different from asking Claude a question, and where would I find it?**

Claude Cowork is built around outcomes. In a Cowork session, you describe the result you want and Claude works through the steps needed to reach it. Those steps can include reading files, using your connectors, and creating documents, so you don't have to spell out each move yourself.

A request such as "read these meeting notes and create a summary document" is the right shape, because it names the finished result. You can start your first session in either of two places: on claude.ai or in the Claude Desktop app. From there, you choose when Claude should ask for your approval before acting.